**Q: As far as I know, you switch on extended thinking with `"type": "enabled"` and a `budget_tokens` value. Adaptive is just an optional alternative on Sonnet 5.5, right?**

That picture is out of date. According to the Claude Cookbook's extended thinking notebook, current models such as Claude Sonnet 5.5 accept only `{"type": "adaptive"}` as the thinking type. The manual-budget form, `{"type": "enabled", "budget_tokens": N}`, is the legacy one, and Claude Sonnet 5.5 answers it with a 400 error.

Adaptive thinking means that the model decides how much to think for each request. On Claude Sonnet 5.5 it is also the default when you omit the `thinking` parameter. Current models have no `budget_tokens`. The control you use instead is effort, passed as `output_config={"effort": ...}` with one of `"low"`, `"medium"`, `"high"`, `"xhigh"` or `"max"`, and the default is `"high"`.